**Inherited connectors: stopping one**

An inherited connector, meaning a link to a Model Context Protocol (MCP) server that was added at a level above, cannot be removed by a lower-level administrator in Claude for Government. It can be kept from reaching the members at that lower level, though. The administrator adds a connector with the same name and selects no products under **Apply to**. This works unless a level above has locked the **Connectors** card.